**Interface resources missing from @ suggestions**

Yusuf develops an MCP server for a weather dashboard that exposes both data resources and MCP Apps UI resources. Testing in Claude Code after an update, he types `@` and sees the data resources suggested but none of the interface ones. He begins to hunt for a bug in his server's registration code.

The omission is intended behavior in Claude Code. Version 2.1.281 (September 23, 2026) changed MCP resource lists to skip MCP Apps UI resources, and this covers both the resource list tool and the @-mention suggestions. The resources were not made unreachable: reading one by its URI still works. To test his server, Yusuf gives Claude the URI of a UI resource and asks it to read that resource, instead of expecting it to turn up in either list.